A `403` from the Claude API's organization webhooks requests (beta, under `/v1/organizations/webhooks` in the Admin API) means the role of the account making the call lacks a permission that the request requires. The error identifies that permission by name. Where the organization role applies, `developer` or `admin` can list and get endpoints, while creating, updating, deleting, and replacing a signing secret need `admin`.